**Reasoning levels and Claude effort**

Reasoning levels are the per-request hints of Apple's Foundation Models framework. The beta Swift package `ClaudeForFoundationModels` (OS 27 betas) maps them to Claude effort for each request:

- `.light` becomes `low`.
- `.moderate` becomes `medium`.
- `.deep` becomes `high`.
- `.custom` accepts a Claude effort name directly, such as `"xhigh"` or `"max"`.

A level that the model doesn't accept is dropped, because a reasoning level is a hint and not a contract. If `fixedEffort:` is set on `ClaudeLanguageModel`, it takes precedence over these hints.